`"schema_enforcement_failed"` is a `stop_reason` value in the Claude Messages API. It means the model's output didn't match the schema of the request's output format or strict tool. The required handling has two parts: discard the response, and don't run its tool calls.

```json
{
  "role": "assistant",
  "stop_reason": "schema_enforcement_failed"
}
```